Each pub-quiz night, a trivia app opens an agent conversation to write the questions. The developer assumes that the conversation is discarded when the host closes the browser tab, so the app has no cleanup step.

Claude Managed Agents (beta) doesn't work that way. Sessions are stateful resources, and their transcripts persist until you delete them. Every quiz night's transcript remains on the platform until the app deletes that session. Delete is one of the session operations, alongside retrieve, list, update and archive, so a cleanup job can page through `GET /v1/sessions` and delete the sessions that are no longer wanted.

The feature's retention status matches this design: it is not eligible for ZDR (zero data retention). The one exception is self-hosted Managed Agents under Legacy ZDR.